Roughly 43% of typical deal flow companies have a logo available through `simple-icons`, an npm package, so the rest need a substitute on the slide. That substitute is an icon built from the company's initial using `sharp`, with one consistent style throughout. A last resort with no external dependencies covers the case where either package will not install: a gray ellipse overlaid with white text, drawn as pptxgenjs shapes. The coverage estimate and fallback chain come from funding-digest, a skill in the partner-built S&P Global plugin in anthropics/financial-services.